A mortgage calculator site has an explainer that walks borrowers through amortization questions. Years of habit led its developer to hand the model a set number of tokens to reason with before each answer. On Claude Sonnet 4.6 the Claude API request included this field, known as manual extended thinking:

```text
thinking: {type: "enabled", budget_tokens: N}
```

Pointing the same code at Claude Sonnet 5 produces a 400 error. Manual extended thinking was already deprecated on Claude Sonnet 4.6, and Claude Sonnet 5 has removed it, so no value of `budget_tokens` is accepted. The replacement is adaptive thinking combined with the effort parameter. Adaptive thinking is on by default on Claude Sonnet 5, so the developer can delete the field. Depth is then set through effort, which trades capability against speed and cost and defaults to `high`.